A Claude Enterprise parent organization can have many organizations linked beneath it, of both the claude.ai and Claude Console types. A customer might keep one for production and another for staging. The linked organizations have identity, single sign-on (SSO), and SCIM in common. Four things stay separate for each one: billing, members, projects, and API keys.